A startup founder is preparing a board update and needs a real example of how long another company took to get a data-heavy, AI-first product built. Anthropic's customer Q&A with Pendo, a product analytics company, offers one. It reports that Pendo took 3 months to build an AI-native product that processes billions of data points. Two Anthropic products were used: Claude Managed Agents, a suite of composable APIs for building and deploying cloud-hosted agents at scale, and Claude Code. The Q&A centers on Novus, Pendo's product that detects and fixes usability issues in customer applications. In citing the number, the founder should present it as one company's result as reported in Anthropic's Q&A: 3 months, billions of data points, Managed Agents and Claude Code.